**Q: I came across a skill called `matter-workspace` in Anthropic's claude-for-legal repo on GitHub. What is it actually for?**

It belongs to the commercial-legal plugin, also titled the Commercial Counsel plugin, and it manages matter workspaces. A matter workspace holds the context of one client or engagement and keeps it separate from every other. The skill is meant for practitioners in private practice who serve several clients, whether they work solo, at a small firm or at a large firm. Those lawyers move across many matters, and context from one must not leak into another. The skill describes itself as "the thin file-management layer that makes that true": its job is to create, list, switch, archive and detach these workspaces.